Only the Claude API writes the `reason` that explains why a telemetry destination is disabled, and a caller has no way to supply it. What a caller does provide when enabling or disabling a registered OpenTelemetry destination is the state's `type`, and nothing more. In the beta Telemetry Destinations endpoints, this input is described by `BetaTelemetryDestinationStateParams`.